**Q: I wrote one skill for Claude Code and want it in all my projects. I have to wrap it in a plugin for that, right?**

No plugin is required. Save the skill in this directory and it's available in every project on your machine:

```
~/.claude/skills/
```

Skills aren't special in this respect. In Claude Code, skills, subagents, hooks, and MCP servers all work on their own, and you can set up any of them without a plugin. A plugin is a directory that bundles such components so Claude Code installs and loads them as one unit. It's the right tool when you want several of them packaged together. For a single skill on your own machine, the standalone setup already does what you described.